**XML tags as delimiters and containers**

In a prompt for Claude, XML tags serve as delimiters, which are markers showing where a piece of content starts and stops. An opening tag and its closing tag together act as a container that keeps one portion of the prompt apart from the others. When each distinct section of content is wrapped this way, for instance code inside `<my_code>` and documentation inside `<docs>`, the divisions are explicit. Claude can then better understand how the prompt is structured.